# Code review: a Claude Code mod written with Node.js habits

The JavaScript hook below, for an already registered `/scan` command, uses the Claude Code mods API (`$`).

```javascript
on('command.run', { command: 'scan' }, async ($, e) => {
  setTimeout(() => $.ui.toast('Scanning'), 500)
  const everything = await $.fs.list('src')
  const rules = await $.settings.read({ key: 'permissions.allow' })
  const file = './engine.wasm'
  const engine = await $.wasm.compile(file)
  return { text: everything.length + ' files in the tree' }
})
```

**`setTimeout`.** The hooks module has no timer globals and no Node.js APIs, and it has no file or network access except through `$`, which acts with the permissions of the user running Claude Code. Standard APIs such as `URL`, `TextEncoder`, `AbortController`, and `crypto.subtle` are fine to use.

**`$.fs.list('src')`.** The result isn't the whole tree, because the call isn't recursive. It returns the entries of `src` alone as `{ name, kind, size, isLink, mtimeMs }`, and those aren't all files. Only files carry a modification time in `mtimeMs`, in milliseconds since the epoch. Other entries have `0`.

**`key: 'permissions.allow'`.** The `key` argument takes the exact name of one top-level key, never a dotted path. Read `{ key: 'permissions' }` and look inside the value, allowing for `undefined` when the key isn't set. `key` requires Claude Code v2.1.304 or later.

**`$.wasm.compile(file)`.** The path must be a string literal relative to the calling file: `$.wasm.compile('./engine.wasm')`. The file can be up to 64 MiB, the method requires v2.1.326 or later, and the resulting module still has to be passed to `WebAssembly.instantiate`.

**For the planned upload step.** `$.http.fetch` follows at most five redirects. A redirect to a different origin keeps only your `accept`, `accept-language`, `content-type`, and `user-agent` headers, so a request that relies on `Authorization` can fail there.